**The `/summarize` command in the research-agent demo**

Anthropic's GitHub repository anthropics/claude-agent-sdk-demos contains research-agent, a multi-agent research system that coordinates specialized subagents to research a topic and produce reports. Its Researcher subagents search the web and save their findings to `files/research_notes/`. The `/summarize` slash command condenses what has accumulated in that folder.

The command is a Markdown file, `research-agent/.claude/commands/summarize.md`. It opens with a frontmatter block holding its description, and the main instruction to Claude follows:

```markdown
---
description: Summarize all current research findings
---

Read all research notes in files/research_notes/ and create an executive summary.
```

Most of the remaining file specifies structure. The summary must have six parts, numbered in this order:

1. Executive Overview
2. Key Insights
3. Detailed Findings by Topic
4. Contradictions and Uncertainties
5. Knowledge Gaps
6. Source Quality Assessment

The first three present what the research found, moving from brief to thorough. The last three describe its limits: what was disputed, what is missing and how dependable the sources were.

Two files come out of the command, both in `files/reports/`. One is `files/reports/executive_summary_[timestamp].txt`, a 1-page summary. The other is `files/reports/detailed_findings_[timestamp].txt`, which holds the full analysis. The file ends with a delegation: "Use the report-writer subagent for professional formatting."